Two columns settle most latency arguments between Claude models. A team whose benchmark sheet lists only time to first token (TTFT) and output speed knows how quickly each model starts and writes, but not when the work is done. A model that is quick on both counts may still finish tasks later. The fix on the Claude API is to run every candidate on the eval, the application's test tasks, and record output tokens per task next to the deciding figure, which is seconds per completed task.